**Skills and MCP connectors in the Claude directory**

Skills and MCP connectors are the building blocks that Claude plugins package. Anthropic said on September 25, 2026 that they would stay as building blocks and that the Claude directory would continue to list them. It also said that, in the future, developers would be able to turn their connector listing into a plugin.